# Pairing transcript: planning a scheduled Slack digest agent

Two engineers plan an agent on Claude Managed Agents, the hosted product where Anthropic runs the agent loop.

**Priya:** Before we run `/claude-api managed-agents-onboard`, what should I have ready?

**Tomás:** A description of the task, since that is step one. Say what the agent should do and what kicks it off: a person, an event or a schedule.

**Priya:** It posts a weekly digest to Slack, so the trigger is a schedule. Do I write the agent config myself first?

**Tomás:** No. That config, which holds tools, skills, model and system prompt, gets drafted from your description. The environment follows, and then a live test session, which is one real run of the agent.

**Priya:** I don't have the Slack credential yet.

**Tomás:** You can start anyway. Once the design brings in Slack, the flow flags that credential. It is collected a single time, at session setup, where `sessions.create()` binds it and a smoke test exercises it.

**Priya:** Could a template save us time?

**Tomás:** Possibly. You pass a quickstart name to the command:

```
/claude-api managed-agents-onboard deep-researcher
```

The names are not arbitrary. Each is the file stem of a template in `shared/managed-agents-quickstarts/`, a directory inside the `claude-api` skill.

**Priya:** We want a second agent next quarter. Is this work thrown away?

**Tomás:** Both configs carry over. The agent config is reusable and versioned. The environment config, which defines the sandbox, can be reused across agents, so the second agent can run on the one we set up now.